**`EDGAR_USER_AGENT`**

`EDGAR_USER_AGENT` is an environment variable that the knowledge-wiki quickstart in anthropics/claude-quickstarts requires whichever Anthropic credential method is in use. It holds the user's name and email address, and it is needed because of SEC policy.

```bash
export EDGAR_USER_AGENT="your-name your-email"  # SEC policy
```

When the variable is missing, the quickstart's scripts send a placeholder contact in its place, and the SEC may throttle or refuse that placeholder.